Last month Sofia, a Microsoft Entra Global Administrator at a construction company, revoked three Microsoft Graph permissions from the Microsoft 365 connector for Claude. Site managers now need one of them back. She restores it by repeating the manual admin consent steps, visiting both URLs in a browser with her tenant ID in place of `{your-tenant-id}`:

```
https://login.microsoftonline.com/{your-tenant-id}/adminconsent?client_id=08ad6f98-a4f8-4635-bb8d-f1a3044760f0
https://login.microsoftonline.com/{your-tenant-id}/adminconsent?client_id=07c030f6-5743-41b7-ba00-0a6e85f37c17
```

The first URL is for M365 MCP Client for Claude and the second is for M365 MCP Server for Claude.

Consenting again is not selective. It adds back every permission that the connector requests, including the write permissions. Sofia therefore returns to entra.microsoft.com, opens M365 MCP Server for Claude under Enterprise Applications, and on the Admin consent tab of Permissions revokes again the two permissions she still wants removed.